Workspace endpoints in the Claude Admin API serve Claude Console (Claude Platform) organizations only, and the same holds for the API key and rate limit endpoints. Claude Enterprise (claude.ai) organizations cannot call them. The restriction extends to the remaining Console-side Admin API endpoints, apart from the shared areas: members, invites, the IP allowlist (beta), and reports from the Usage and Cost Analytics API.